**Storing replies whole in a Python history**

Recent turns can only be resent exactly if they were saved exactly, and Anthropic's Python loop for the Claude API saves each reply's entire content:

```python
response = client.beta.messages.create(
    model="claude-opus-5-6",
    max_tokens=8192,
    system=SYSTEM,
    betas=["compact-2026-09-04"],
    messages=history,
)
history.append({"role": "assistant", "content": response.content})
```

Its summarizing call reuses that model and the `SYSTEM` prompt but raises `max_tokens` to 16000. The list in this keep-tail compaction example (beta) is annotated `list[BetaMessageParam]`, a type that comes from `anthropic.types.beta`.